When a click fails during a karaoke-room booking, the app copies one error message into the result of every call in that turn. The clicked button and the untouched steps all look equally broken.

Claude's browser use tool (`browser_toolset_20260801`) treats these cases differently. Suppose `claude-opus-5-6` sends `left_click`, `type` and `key` together, and the click fails. The failed block gets `is_error: true` with a text description of what went wrong, written by the app. The `type` and `key` blocks aren't run at all. Each of them gets `is_error: true` and this exact text:

```json
{
  "type": "tool_result",
  "tool_use_id": "toolu_01Ez4kLb1nQ2vXo8sJ9pWm3c",
  "toolset_name": "browser",
  "content": "Not executed: an earlier action in this turn failed.",
  "is_error": true
}
```

All three results travel in one `user` message, each matched by `tool_use_id` and echoing `toolset_name`.